**Deciding where a fact about a tool goes**

Suppose a developer has two things to tell Claude about a room-booking tool built with the MCP Python SDK: it doesn't check equipment, and its `hour` input follows a 24-hour clock. The first statement concerns the tool as a whole, and its place is the docstring, the triple-quoted text that the SDK turns into the tool's description. The second concerns one input, and its place is that input's type hint, the annotation such as `int` in `hour: int` that the SDK turns into part of the `inputSchema`.